**Logs versus spans: what does the Anthropic Rust SDK give me for observing Claude calls, and what does each one take to set up?**

It offers both, with different setups. Logging goes through the `tracing` crate. To see every request and response, install a subscriber and run the program with the environment variable `RUST_LOG=anthropic=debug`:

```rust
tracing_subscriber::fmt::init();
```

Spans use OpenTelemetry and require a Cargo feature:

```bash
cargo add anthropic --features opentelemetry-0_33
```

With that feature on, the SDK emits one span per request and sends it to the OpenTelemetry tracer provider that your application registers. The `telemetry` entry in the crate's docs.rs reference shows the setup. The SDK is in beta, so minor releases before version 1.0 can include breaking changes.